After a first test call, the author of a spreadsheet add-in that fills cells with current facts is staring at raw JSON. Is the answer finished, what was typed into the search, and how much was used?

A completed direct search with Claude's web search tool on the Messages API answers all three. The query sits in `input.query` of the `server_tool_use` block named `web_search`. An excerpt of an example response, with the other content blocks left out:

```json
{
  "content": [
    {
      "type": "server_tool_use",
      "id": "srvtoolu_01WYG3ziw53XMcoyKL4XcZmE",
      "name": "web_search",
      "input": {"query": "claude shannon birth date"}
    }
  ],
  "usage": {
    "input_tokens": 6039,
    "output_tokens": 931,
    "server_tool_use": {"web_search_requests": 1}
  },
  "stop_reason": "end_turn"
}
```

This response ended with `end_turn` rather than `pause_turn` or `tool_use`, which would call for a follow-up request. It consumed 6039 input tokens and 931 output tokens, and `web_search_requests` shows one search.